**Q: My parser treats every money field in the Claude API's spend limit approval response as whole cents, and it choked on "12050.5". Is that a bug?**

No, that value is valid. It comes from `period_to_date_spend` inside `spend_summary`, the part of the Approve Spend Limit Increase Request response that reports the member's effective limit. The field is a string in minor units (cents for USD) and may carry up to three decimal places, because metered usage is not rounded to whole cents. It reads as `"0"` when the spend reading is temporarily unavailable.

The other `spend_summary` fields are `actor`, `amount`, `auto_raise`, `currency`, `period`, `scope`, `source` and `spend_limit_id`. Here `amount` is an integer string or `null`, and `null` means no limit applies for that row's `period`, though another period may still cap the member.